**Q: I like to see progress while I wait. Am I right that `k12-lesson-plan-creation` is supposed to tell me what's happening as it builds my lesson?**

Yes. Anthropic's `k12-lesson-plan-creation` skill tells Claude to keep the teacher posted in two ways. Once you have answered the draft offer, a question that sets your path, Claude is to say in one or two sentences what it is about to do. The skill's example mentions looking up the standard and then building "your lesson plan, student materials, and observation template."

When a task-list or to-do tool is available, Claude is also told to outline the skill's steps there so you can watch them check off. The only accepted reason to skip the outline is that no such tool exists in the conversation.